**Reconciling an identity provider roster with Claude Enterprise groups**

Your identity provider's roster says who belongs on a team, and a Claude Enterprise group may say something different. Checking the two against each other takes two passes with the Admin API. The first pass lists every group and saves its `id`, `name`, and `role_ids`. The second pass covers only the groups whose roles are sensitive: fetch each page of members and match their email addresses against the roster. Those members come from `GET /v1/organizations/rbac_groups/{rbac_group_id}/members`. Group endpoints exist only for Claude Enterprise organizations, so Claude Console organizations cannot run this audit.